**Where a new listener file goes**

To add an event-driven script to the email-agent demo (Anthropic's claude-agent-sdk-demos repository), give it a TypeScript file of its own, in the style of `boss-urgent-watcher.ts`, `daily-summary.ts`, `package-tracking.ts` or `auto-archive-newsletters.ts`. The types it needs are defined once for all such scripts and imported like this:

```typescript
import type { ListenerConfig, Email, ListenerContext } from "../types";
```

That path points to `agent/custom_scripts/types.ts`, because these scripts, called listeners, are stored in the folder beside it: `agent/custom_scripts/listeners/`.